**Does attaching a key cover what was stored earlier?**

It does not. Consider a Claude Platform workspace that a team has used for months: the data it holds remains under Anthropic's key even once the team's own key is attached. For that reason, the better starting point for a customer-managed encryption key (CMEK) is a newly created workspace. Whether new or old, the workspace has to be one that retains data.